**Poll for Work, Acknowledge Work and Record Heartbeat: who calls them**

Poll for Work, Acknowledge Work and Record Heartbeat are three of the Work endpoints in the Claude API's beta Environments reference. The pre-built environment worker that comes with the SDKs and CLI calls them automatically as it orchestrates sessions with self-hosted sandbox environments. Anthropic's documentation for each of the three carries the same note: the endpoints are "included here as a reference; you do not need to invoke them directly."